Among the Claude Messages API's `stop_reason` values, `schema_enforcement_failed` concerns requests that use structured outputs or strict tool use. It indicates that the output did not match the schema supplied with the request, which happens only in rare cases. Models later than Claude 5.5 can report the mismatch this way. The required reaction has two parts: discard the response, and do not run any tool calls that it contains.